**What Claude.ai users did most often**

Iterating and refining appeared in 85.7% of the Claude.ai conversations that Anthropic sampled, far ahead of any other fluency behavior. Just over half, 51.1%, had users clarify their goal before asking for help, and 41.1% included examples of what good looks like. Specifying format and structure tied with setting the interaction mode at 30% each, and tone and style preferences were communicated in 22.7%. These were the six most prevalent of the 11 behaviors measured in the AI Fluency Index of February 2026.